`platform` tells the `cma-sandboxes` Helm chart for Claude Managed Agents (beta) what kind of Kubernetes cluster it's being installed on. It takes `gke` for Google Kubernetes Engine, `eks` for Amazon EKS, and `generic` for any other cluster. For an EKS cluster, the line in `cma-values.yaml` is:

```yaml
platform: eks
```

Omitting it makes the install fail. Two more settings in the values file are required in the same way: `egress.clusterCIDRs` and `egress.cmaServer.public`.